**How the removal and addition check edits a result**

The removal and addition check in a measured latency search (many speed changes to a Claude API workload, weighed on an eval) can rewrite a chosen result. It drops a kept change if taking that change away alters nothing measurable on what it targets, on the principle that fewer changes is better. It brings in an added change if the addition helps. When a helpful addition goes in, the check is repeated once on the new result.